Claude Code can synthesize customer reviews across G2, Capterra, Reddit, and the App Store to surface recurring complaints and unmet needs, says Anthropic's "The Founder's Playbook: Building an AI-Native Startup," which calls this essentially free qualitative research on competitors' customers. The accompanying exercise directs Claude Cowork to synthesize competitor reviews and identify the top complaints that existing solutions haven't resolved. A hypothesis addressing one or more of them is strong evidence of problem-solution fit, meaning a real problem solved for real people.